First-try success in support ticket routing can be counted from either side. A team using Claude can tally the tickets that needed a new assignment, aiming to stay under 10 percent and knowing that the best systems reach 5 percent or less. It can also divide correctly assigned tickets by total tickets and compare the result with a common 90–95 percent benchmark, which shifts with the complexity of the support structure. The first count is the rerouting rate, and the second is routing accuracy.